**Q: My error doesn't quite match what I found searching. Claude Code says `installed_plugins.json` "holds records under" several ids, and a coworker's says the file is "in a format (version N)" it doesn't know. Different bugs?**

Both are variants of Claude Code's unreadable-record message for `installed_plugins.json`, the file of plugin install records. The singular wording is `holds a record under "<id>" that this version of Claude Code cannot read`. When several records can't be read, it becomes `holds records under`, which is your case.

Your coworker's version appears when the whole file declares a format their Claude Code version doesn't know. The message then reads `installed_plugins.json is in a format (version <N>) that this version of Claude Code does not know`. For either wording, start by updating Claude Code with `claude update`.